**Fetching a key config with AWS credentials**

Kwame's team at a game studio reaches Claude through AWS. He has an access key, a secret key and a session token in his shell, and the snippet a friend sent him, aimed at `api.anthropic.com` with a bearer token, doesn't match his setup.

On Claude Platform on AWS, the Get External Key call, which retrieves one CMEK external key config by ID, uses a regional AWS host and SigV4 signing:

```bash
curl https://aws-external-anthropic.$AWS_REGION.api.aws/v1/organizations/external_keys/$EXTERNAL_KEY_ID \
    -H 'anthropic-version: 2026-10-21' \
    --aws-sigv4 "aws:amz:$AWS_REGION:aws-external-anthropic" \
    --user "$AWS_ACCESS_KEY_ID:$AWS_SECRET_ACCESS_KEY" \
    -H "x-amz-security-token: $AWS_SESSION_TOKEN" \
    -H "anthropic-workspace-id: $ANTHROPIC_AWS_WORKSPACE_ID"
```

`AWS_REGION` appears twice, once in the hostname and once in the signing string. Kwame passes his key pair through `--user`, his session token through `x-amz-security-token`, and his workspace ID through the `anthropic-workspace-id` header.